**Checklist: showing a multiagent session on the projector**

Run through these items before presenting a Claude Managed Agents session in which a coordinator agent delegates to subagents. The tool is the `ant` CLI's beta command `ant beta:sessions connect`.

- [ ] **The session exists and you have its ID.** The ID is the one argument the command needs. It gives you a choice of two views:

```sh
ant beta:sessions connect sesn_011CZkZAtmR3yMPDzynEDxu7
ant beta:sessions connect sesn_011CZkZAtmR3yMPDzynEDxu7 --web
```

The first line opens a terminal view. The second serves the Console session viewer locally.

- [ ] **You picked `--web` if the audience should see subagents at work.** The browser viewer follows each thread of the session. The terminal view is limited to the primary thread, which shows what the coordinator and subagents say to each other but leaves out the other threads.

- [ ] **You start the command shortly before opening the page.** It prints a URL that works once and only within two minutes, so a link saved the evening before is useless.

- [ ] **You decided which browser gets the URL.** By default `ant` opens the browser itself. Pass `--no-browser` to skip that and paste the printed URL where you want it. Refreshing that tab is fine. A second window or browser needs a fresh run of the command.

- [ ] **The `ant` process stays alive.** Its server listens on `127.0.0.1` until you press Ctrl+C, and the page depends on it.

- [ ] **You know where the credentials are.** The page talks to the local `ant` process and nothing else. That process makes the API calls, so credentials never leave the CLI.